**Which model to retry when the fallback couldn't be attempted**

A request to Claude's beta Messages API can be refused at a moment when the fallback model is overloaded or its rate limit is exhausted, so no fallback attempt happens. The refusal then tells the caller which fallback model to retry directly. Outside those circumstances the suggestion is null. The model name is found in the response at `stop_details.recommended_model`, part of the `BetaRefusalStopDetails` object.